The design-space-explore skill, part of Anthropic's Claude for Manufacturing plugin, generates variants of an engineer's existing CAD model in Autodesk Fusion. Step 5 of its workflow, titled "Capture per-variant properties," records what each generated variant looks like in numbers. For every variant, Claude captures the parameter values that were applied, the mass, the volume and the bounding box, along with any other property the Fusion model computed. The named properties are a minimum rather than a closed list.